**Our finance lead assumes that moving to a current Claude generation always lowers the bill. Is there a quick test for our workload?**

It depends on the workload, and one bounded probe shows which kind you have. In an eval-driven cost search on the Claude API, you walk a grid of model tiers and effort levels. Start at the entry cell: the highest cost-plausible new-generation tier at low effort, scored against a quality floor that you registered beforehand. The result separates ordinary workloads from frontier-hard ones, and that regime decides whether upgrading is a cost lever or a quality lever. In two measured migrations, the entry cell passed on the ordinary-workload eval and failed the floor on the frontier-hard eval. Re-test any result that lands inside your noise bar (the run-to-run score variation) near the floor.